Someone who wants to switch off, remove, or update an installed Claude plugin, or disconnect one of its connectors, does all four from a single list in claude.ai or the Claude desktop app. There are three ways to reach it: go to claude.ai/customize/plugins/yours, open **Settings > Plugins**, or, if **Customize** appears in the sidebar, open **Customize > Plugins**. Plugins shared with you by other people show up alongside the ones you added. This list is called "your plugins."